An associate new to the firm is asked to skim a colleague's prep document for a trust's private-fund review and find only what needs attention. She wonders where to look. Briefs written with the `/alts-brief` skill, part of Anthropic's Claude for Financial Advisors plugin, follow a fixed order: the Executive Summary, then the position table, then the flags. Flags are the items raised for the advisor's attention, such as cash needed for upcoming capital calls, concentration and stale as-of dates. The table sits above them because the flags cite its rows. The skill also tells Claude to give the flags their own heading, so an advisor who is short on time can go straight to them. The associate can jump to that heading and look up at the table whenever a flag points to a row.